While linking her records to Claude, Bao, a restaurant manager, sees four health systems already listed. One is an urgent care clinic whose password she lost years ago, and she worries that it will block everything.

It won't. During setup of the HealthEx connector (Claude Pro, Max, and Ultra users in the United States), she reviews the health systems where records were automatically found and logs in to the portals one by one. For a missing login, or records she doesn't want included, she chooses Skip Records from this Provider.

Each portal asks her to consent to the provider giving HealthEx access, which is expected. On EPIC sites, data sets are checked by default and she can unselect any she wants to leave out. She then has to select a duration, and any timeframe is acceptable.